**A PC-wide proxy policy that task commands ignore**

Rashid administers Windows desktops at an insurance broker and sets the proxy for the whole PC by policy. In Claude Desktop on 3P (third-party), the `curl` and `pip` commands that Claude runs in tasks bypass it.

Those commands run in the sandboxed shell, an isolated environment. On Windows, the shell follows only the user's own proxy settings. When a policy sets the proxy for the whole PC, the proxy must be pinned from managed configuration for the shell to use it.

Rashid adds a `REG_SZ` value under `HKLM\SOFTWARE\Policies\Claude`:

```
Name:  egressProxyUrl
Value: http://proxy.example.com:8080
```

Users then quit and reopen Claude Desktop, which reads the key once at launch. Pinning requires Claude Desktop 1.44121.1 or later; earlier releases ignore the key. Commands in the shell now receive the proxy as `HTTPS_PROXY` and `HTTP_PROXY`, while loopback and `.local` hosts still connect directly.